For a first trial of keyless access, the author of a birdwatching-log summarizer wants every setting visible in one Python file instead of scattered across environment variables. His platform already writes an identity token to disk.

The Anthropic Python SDK accepts explicit Workload Identity Federation credentials. `IdentityTokenFile` points at the identity provider's JWT, and `WorkloadIdentityCredentials` holds it together with the rule, organization, service account, and workspace IDs:

```python
from anthropic import Anthropic, WorkloadIdentityCredentials, IdentityTokenFile

client = Anthropic(
    credentials=WorkloadIdentityCredentials(
        identity_token_provider=IdentityTokenFile(
            "/var/run/secrets/anthropic.com/token"
        ),
        federation_rule_id="fdrl_...",
        organization_id="00000000-0000-0000-0000-000000000000",
        service_account_id="svac_...",
        workspace_id="wrkspc_...",
    ),
)

message = client.messages.create(
    model="claude-opus-5-6",
    max_tokens=1024,
    messages=[{"role": "user", "content": "Summarize today's sightings."}],
)
```

He replaces the placeholder IDs with his own, and the SDK takes care of exchanging and refreshing the token. When the summarizer goes to production, the recommended pattern is a client built with no arguments.